The Claude Team plan is meant for groups: it needs at least two members and is not intended for individual use. Billing comes in two options, monthly and annual, and the person creating the Team account picks one of them during sign-up. A pair of coworkers is enough to satisfy the member minimum.